# Decision Guide: Which Work Should an In-House Legal Team Pilot With Claude?

Anthropic's guide "Claude for the legal industry" gives in-house teams several ways to choose a first job for Claude.

**If the team does not know where to begin,** the guide suggests solving this cold start problem with Claude itself. Claude is pointed at the department's inbox, ticket queues and other work, and it analyzes the legal ticket requests to show where it might assist.

**If a candidate task is document-heavy and standard in shape,** it fits the guide's advice for a pilot. The in-house examples are NDA (non-disclosure agreement) triage and PIA (privacy impact assessment) drafting. For a law firm, the guide offers diligence document review and first-draft research memos instead.

**If the matter is novel or high-stakes,** the guide warns against piloting Claude on it without strong human review.

**If the team needs more candidates,** the guide lists these in-house uses:

- Contract review and redlining against playbook
- NDA triage and counterparty paper review
- Privacy impact assessments and data subject requests
- Outside counsel billing review and matter management
- Marketing copy and product feature review
- Board materials preparation and corporate governance tasks
- Regulatory monitoring and compliance updates

Anthropic describes such lists as illustrative rather than exhaustive. The pattern behind them, according to the guide, is that legal teams tend to bring Claude standard-shape, document-heavy work first, and a human reviews it before it ships. Claude handles the drafting, which leaves reviewers free for work that requires judgment, such as client counseling and final contract review.